**`created_at` and `updated_at` in `anthropic_beta_memory`**

`created_at` and `updated_at` are read-only String attributes of the Anthropic Terraform provider's `anthropic_beta_memory` data source. `created_at` records when the memory was created, and `updated_at` records when it was last changed, both in RFC 3339 format. The author of the last change is found elsewhere: in `created_by` on the memory version that the data source's `memory_version_id` attribute references.